# How to pick the server version number for the MCP Registry

A Model Context Protocol (MCP) server cannot go into the MCP Registry (currently in preview) without a version string. It belongs in the top-level `version` field of `server.json`, next to fields such as `$schema`, `name`, `title`, `description` and `packages`. The number to put there depends on how the server is delivered. The excerpts below show only the relevant fields.

**Step 1: identify the kind of server.** A local server lists one or more entries under `packages`. A remote server lists a URL under `remotes`.

**Step 2a: local server, one package.** Copy the package's version into the top-level field, which prevents confusion between the two numbers.

```json
{
  "version": "1.2.3",
  "packages": [
    {
      "registryType": "npm",
      "identifier": "@my-username/my-server",
      "version": "1.2.3",
      "transport": {
        "type": "stdio"
      }
    }
  ]
}
```

**Step 2b: several packages.** Their versions may differ, so let the top-level value state the overall release and leave each package entry with its own number. A server at `1.3.0` can list an npm package at `1.3.0` together with a nuget package at `1.0.0`.

**Step 2c: remote server with an API version.** Line the server version up with the version of the API. Here `2.1.0` corresponds to the `v2.1` at the end of the URL.

```json
{
  "version": "2.1.0",
  "remotes": [
    {
      "type": "streamable-http",
      "url": "https://api.myservice.com/mcp/v2.1"
    }
  ]
}
```

**Step 3: check the result.** Confirm that the top-level `version` is present and that it tracks the package, the overall release or the API, whichever applies.